**Q: `AccessDenied` in CloudTrail for a Claude Tag federated AWS role. What do I check?**

Inspect the role's trust policy. Condition keys must start with `identity.anthropic.com/agents:`. The `aud` condition is `StringEquals` on `sts.amazonaws.com`. The `sub` condition must match the token's subject, either with `StringEquals` on the agent's full subject or with `StringLike` across your organization:

```json
{
  "StringEquals": {
    "identity.anthropic.com/agents:aud": "sts.amazonaws.com"
  },
  "StringLike": {
    "identity.anthropic.com/agents:sub": "wimse://identity.anthropic.com/org/<your organization ID>/agent/*"
  }
}
```

Before adding a full subject, check that it starts with your **Subject prefix**, `wimse://identity.anthropic.com/org/<your organization ID>/agent/`. Also confirm that the role still exists under the same name, because `AccessDenied` appears when the role was deleted or renamed.